Customer-owned storage in Enterprise Frontier Safeguards (EFS, in beta) uses bucket lifecycle rules in both supported clouds, but the rules work differently. On Google Cloud Storage, the bucket's own rules delete an object of Sealed Safety Data once it is more than 28 days old, and you must not change them. An Amazon S3 bucket keeps versions, so a delete by Anthropic's maintenance role leaves the old version in place, and the lifecycle rules permanently delete that version at least 3 days later.